**When the Claude Cookbook RAG judge fails an answer**

The end-to-end judge in the Claude Cookbook's Retrieval Augmented Generation guide (July 2, 2024) was Claude 3.5 Sonnet in the recorded run, and it gave each generated answer a true or false verdict against a reference Correct Answer. It failed answers on two grounds. The first was a missing critical piece: a partly right answer was marked incorrect if it dropped one region from an availability list or left out a release date. The second was contradiction of the Correct Answer's core claim, and detailed reasoning did not rescue an answer that reached the opposite conclusion.